Priya manages desktops for a publishing house and is reviewing the Claude Desktop profile she is about to push through her MDM (device management) tool. It sets three keys, `chatTabEnabled`, `chatAdvancedFileAnalysisEnabled` and `coworkTabEnabled`, to `false`, and she is writing a note to colleagues about what they will see in the app. She assumes those values also keep the newer combined experience switched off.

They do not. Unified Claude is on by default in current versions of Claude Desktop, even if the deployed profile sets any of those three keys to `false`.

Her rollout note should therefore treat Unified Claude as on by default for devices running a current version, and she should not count on those three values to change that default.